**Pinning, as applied to listed agents**

Pinning ties each agent in a `predefined_agents` list to one version. In Claude Managed Agents (beta), the configuration of the listing agent is snapshotted when that agent is created or updated, and the agents it references keep the versions resolved at that time. The rule covers the list under `subagents` and the list under `workflows` alike. Changes made later to a referenced agent's definition aren't picked up. When an update to the listing agent leaves the list out of the request, the pins that already exist are retained.